**Trying out a shorter period is not a safe experiment**

A newly appointed Owner of a Claude Enterprise organization at a publishing house wants to try a shorter storage time for conversations. His plan is to save the lower number, see how editors react, and switch back if they complain.

The setting belongs to custom data retention controls, the Enterprise plan feature that manages how long Claude stores chat and project data, and his plan has a serious flaw. When retention settings are modified, any data that falls outside the new retention period is deleted immediately upon saving. Data past its retention period is permanently deleted and cannot be recovered, so restoring the longer period later would not bring anything back.

If he moves to the 30-day minimum, for instance, data whose last activity falls outside that window is removed when he saves. The editors should be consulted beforehand.